**Q: What's the link to my connector's page in the Claude directory, and can I rename the last part of it later if we rebrand?**

Once published, a directory connector has a permanent listing URL built from its slug, the identifier at the end of the path:

```text
https://claude.ai/directory/connectors/SLUG
```

Dovetail's listing, for instance, is at `https://claude.ai/directory/connectors/dovetail`, and opening it shows the description and screenshots.

You get your slug when Anthropic approves the submission, and it can't be changed after that. A rebrand won't let you alter that part of the URL.